**Direct LLM provider integration as an MCP migration path**

Integrating directly with the APIs of large language model (LLM) providers is the migration path that the Model Context Protocol (MCP) specification gives for one of its Deprecated features. That feature is Sampling, which was deprecated by SEP-2577 in revision 2026-07-28. Implementations that already use Sampling SHOULD move before the first revision released on or after 2027-07-28. From that revision on it can be removed, although the actual removal may happen later.